**Model router question: when we hand a chat from one model to another, what should we send once Claude Haiku 5.5 is in the mix?**

Send the entire history. If a router or fallback in your application moves a conversation between models, it should keep passing the whole conversation along in each Messages API request after you migrate to Claude Haiku 5.5.

Be aware that some model switches drop the conversation's reasoning, so don't assume it survives every handoff. Review the switches your router makes as part of the migration. This check belongs on the list whether you start from Claude Haiku 4.5, Claude Haiku 3.5 or Claude Haiku 3.